**`chat_cowork_unified_metrics.chat` under a project filter**

`chat_cowork_unified_metrics.chat` can take the place of `chat_metrics` when the Claude API's List User Activity endpoint (Claude Enterprise plan) is called with a `project_id` filter. The switch is decided per member and per day. On any day a member sent a chat message in Chat and Cowork unified, all of that member's project activity for the day is counted in `chat_cowork_unified_metrics.chat` instead of `chat_metrics`.

```http
GET /v1/organizations/analytics/users?filter[]=project_id:claude_proj_...
```